The `leave-tracker` skill in Anthropic's employment-legal plugin has a fallback for when it finds no leave data. The fallback applies when both conditions hold: no HRIS (human resources information system) is connected, and this file does not exist:

```
~/.claude/plugins/config/claude-for-legal/employment-legal/leave-register.yaml
```

In that case the skill instructs Claude to prompt the attorney either to upload a leave spreadsheet or to add entries using `/employment-legal:log-leave`.